Before launching a real-estate listing writer, the founder asks her developer a budgeting question: when Claude declines to write something, and the app asks a second model, is there a penalty fee? The app runs `claude-sonnet-5-5` on Amazon Bedrock and may move to the Claude API later.

No such fee exists. On Claude Platform, a refusal (a request that the model declines) and a fallback (a retry on another model) have no charge of their own. Some refusals are billed and some are not. A billed one costs what any other request costs, at the model prices of the model that ran it, here Claude Sonnet 5.5. The retry is its own charge at the second model's prices.

Moving off Amazon Bedrock leaves this part of the plan unchanged, because these billing rules apply on every platform.